After three attempts, the developer of a theater stage-management assistant (Claude Sonnet 5.5, TypeScript SDK) still cannot stop a lighting-desk connector from re-listing its tools, and the `inline-tools-2026-09-15` beta is not an option for this product. Each re-list invalidates earlier reasoning.

Preserved thinking on the Claude API requires replayed `thinking` blocks to match the conversation as first sent. When an edit has no natural append-only form, the deliverable is a decision instead of code:

1. Measure what the edit costs.
2. Set `prefix_mismatch_behavior` explicitly under the header: `"error"` fails loudly, `"drop_block"` degrades and keeps serving. Production avoids `"error"` while a measured cause is unfixed.
3. Log `input_transformations` or the 400s, whichever setting is chosen.
4. Record the cause as *measured and decided*, with the setting and its cost, so the next engineer does not reopen the argument.